**Self-test: `task_budget`, `max_tokens` and mid-task changes**

A task budget is an advisory token allowance for a whole agentic loop, set in `output_config.task_budget`. It is a Messages API beta (header `task-budgets-2026-03-13`) on supported models such as Claude Opus 5.6. Answer each item before reading on.

**1. A request has `max_tokens=128000` and a budget `total` of 64000. Must one be changed?**
No. The values are independent, and neither has to sit at or below the other. The budget spans a loop that may contain many requests, whereas `max_tokens` governs one request at a time. A budget larger than `max_tokens` is equally valid.

**2. A response arrives truncated with `stop_reason: "max_tokens"` while plenty of budget remains. What happened?**
That request hit its hard cap on generated tokens. `max_tokens` stays the enforced output limit even when a task budget is present.

**3. Effort is set to `max`. What is the least `max_tokens` should be?**
It should be 64k or more. The same holds for `xhigh`, since Claude needs space to think and act within each request.

**4. Halfway through, the user widens the assignment. How does the budget grow?**
Put a new `task_budget` in the top-level `output_config` of the next request:

```python
output_config = {
    "effort": "high",
    "task_budget": {"type": "tokens", "total": 128000},
}
```

Java and PHP spell these `taskBudget` and `outputConfig`. C# and Go use `TaskBudget` and `OutputConfig`.

**5. What does that change cost?**
It costs prompt cache hits. Prompt caching reuses stored prompt prefixes, and the budget belongs to the rendered prompt, so entries created under the old value no longer match.

**6. Is lowering `task_budget.remaining` on every follow-up request harmless bookkeeping?**
No. Each new value invalidates any cache prefix that contains it.